List RBAC Group Members can be called from a shell with curl. The Claude API request places the group's ID in the URL through `$RBAC_GROUP_ID` and passes the API key, held in `$ANTHROPIC_API_KEY`, as a Bearer token in the `Authorization` header:

```bash
curl https://api.anthropic.com/v1/organizations/rbac_groups/$RBAC_GROUP_ID/members \
    -H 'anthropic-version: 2026-10-21' \
    -H "Authorization: Bearer $ANTHROPIC_API_KEY"
```

The command also sends the optional `anthropic-version` header. It applies to Claude Enterprise organizations, the only ones with access to the RBAC Groups API.